**Q: We administer everything at claude.ai. A blog post told me to grab an `org:admin` token. Does that advice apply to us?**

It doesn't. Managing your organization at `claude.ai` means you have a Claude Enterprise organization, and a program that manages one uses an **Enterprise Admin API key**. That key reaches what its scopes allow and nothing further.

The `org:admin` token belongs to the other product. For a Claude Console organization, managed at `platform.claude.com`, the two credentials are a Console Admin API key and a token with the `org:admin` scope, and both reach the whole organization. Where you manage the organization decides the credential, so in your case it's the Enterprise Admin API key.